Reading the scopes from a Zoom Server-to-Server OAuth token can be done by decoding the JWT. After the token is split on `.` into `parts` and found to have three of them, the second one is base64-decoded and JSON-parsed:

```javascript
const payload = JSON.parse(Buffer.from(parts[1], 'base64').toString());
```

The values `scope`, `exp` and `aud` are then returned from that payload. The partner-built Zoom plugin for Claude shows this decoding step inside its example `getTokenInfo` function, which belongs to the plugin's Authorization Patterns reference.